**Q: I cloned with `git clone --filter` to save space. Will Claude Code's `--cloud` upload handle that, and will the session have my history?**

It can upload, but without history. On macOS, Linux, and WSL, when `claude --cloud` uploads a partial clone, meaning one made with `git clone --filter`, it sends a snapshot of the working tree rather than the repository's history. The condition is that the clone holds every tracked file locally.

A full clone is treated differently: its bundle, the packaged copy of the repository that the cloud session receives, includes the repository history across all branches, as long as it stays under 100 MB.